**Q: New to this. Our LLM gateway has its own list of models. How do I get them to show up when developers pick a model in Claude Code?**

Turn on model discovery with `CLAUDE_CODE_ENABLE_GATEWAY_MODEL_DISCOVERY`. With that variable, Claude Code queries the gateway's `/v1/models` endpoint at startup and adds results to the `/model` picker.

Not everything on the list gets through: Claude Code adds the returned IDs that contain `claude` or `anthropic`. The gateway also has to serve `/v1/models`, which is optional for gateways, so confirm that yours does. Include the variable in your rollout when the endpoint exists and you want developers' pickers populated from it.